**I'm new to the organization side of the Anthropic Python SDK. Where do plugin marketplaces live? I looked under `client.organization.plugins` and found nothing.**

Marketplaces are a sibling resource, `client.organization.plugin_marketplaces`. Three of its methods read or change them:

- `list(**params)` calls GET /v1/organizations/plugin_marketplaces and returns `SyncPageCursor[PluginMarketplace]`, a cursor-paginated page.
- `retrieve(marketplace_id, **params)` calls GET /v1/organizations/plugin_marketplaces/{marketplace_id} and returns one `PluginMarketplace`.
- `update(marketplace_id, **params)` sends a POST to that same path and also returns a `PluginMarketplace`.

```python
marketplaces = client.organization.plugin_marketplaces.list()
marketplace = client.organization.plugin_marketplaces.retrieve(marketplace_id)
```

In this snippet, `client` is the SDK client and `marketplace_id` is the ID of the marketplace you want to read.